**My understanding is that with Docfarm I can fix a document from inside Claude after it's already shared, and also put a password on it. Is that accurate?**

That matches what Docfarm's listing in the Claude marketplace says. On editing, the plugin lets users change anything in a hosted document inside Claude, and the change is pushed as a live update instantly. On protection, the listing gives two options: setting a password on the document, or requiring readers to give their names. A typo noticed in a shared proposal can be corrected in Claude and go live straight away.